A listener in Anthropic's Email Agent Demo is a TypeScript file placed in `agent/custom_scripts/listeners/`. Each one exports a `config` object that defines the event type and metadata, and a `handler` function that filters and processes events. Actions such as notifying, archiving or starring go through methods on `ListenerContext`. The system loads enabled listeners automatically and executes them when a matching event occurs.